**Prompt, run or skip: deciding what a Managed Agents tool call needs**

A Python client for Claude Managed Agents must choose an action for each tool call. The reference loop for custom tools (beta; Python 3.11+, `anthropic` 2.19.0+) asks the user whenever the state is `ask`, for custom, built-in and MCP tools alike. It executes a tool only when the call is `agent.custom_tool_use` and the state is `allow`, and it leaves `deny` and closed calls alone. Faced with any other permission on a custom call, it raises `RuntimeError` and does not run the tool. The state comes from tracked events first, then from `evaluated_permission`.

```python
state = states.get(call.id, call.evaluated_permission)
```